One measurement guides how long a Claude API prompt cache entry should live: the time from the start of one request to the start of the next request with the same prefix. When that interval stays below 5 minutes, the default 5-minute lifetime fits. Intervals from 5 to 60 minutes point to the 1-hour lifetime. Beyond an hour, neither setting helps directly. The setting being chosen is the TTL, or time-to-live, controlled by the optional `ttl` field of a `cache_control` marker.